**Case Study: Did the Shorter Prompt Hurt a Claude Recipe Rewriter?**

A cooking site uses the Claude API to rewrite submitted recipes in its house voice. An engineer cut the prompt in half and needed to know whether version 2 was better or worse than version 1.

Her first plan was to have a model judge rate each rewrite separately and subtract the averages. "House voice" is a fuzzy criterion, though, and model judges handle "which of these two is better" more reliably than they place a lone output on an absolute scale. With criteria this loose, a direct comparison tends to be more accurate than the difference of two independent scores.

She switched to pairwise blind comparison, which suits comparative questions such as v1 versus v2 or a model migration. For each case, a judge reads the original recipe and two rewrites, one from the baseline and one from the current system, and picks the better. A short rubric is optional. The Python runner shuffles positions on every case:

```python
import random

pair = [("baseline", ref_text), ("variant", new_text)]
random.shuffle(pair)
candidate_a, candidate_b = pair
```

The judge may also return `tie` or `both_bad`, so it is never forced to name a winner.

More prompt rounds were planned, a process called hillclimbing, so she fixed the reference before starting. Version 1's rewrites were written to disk once, in the pattern `baseline/ref/<id>.html`, and every later variant's fresh output is judged against those files. Regenerating them would silently change what "win rate" means from one round to the next. The baseline's own rows carry the neutral value `win = 0.5`, because the report breaks when the primary metric is missing on the reference variant.